"How to integrate APIs seamlessly" is an article that Anthropic published on claude.com, dated October 27, 2025 and filed under the Claude Code product. It argued that teams should move from reactive debugging to systematic integration planning. In its account, most teams code an integration, ship it to production and retrofit error handling once failures appear. The article proposed handling authentication, rate limits and edge cases from the start, before they break production.